Appending each streamed element to the previous one would repeat text in a Swift app that uses Claude for Foundation Models (beta, for Apple's OS 27 betas). The elements are snapshots that already include everything produced so far, not deltas, so each new one replaces the last. The `LanguageModelSession` method that delivers a response incrementally in this way is `streamResponse(to:)`, consumed with `for try await`:

```swift
let stream = session.streamResponse(to: "Summarize today's top science stories.")
for try await partial in stream {
  print(partial.content)
}
```